Years of wiring up contact forms taught a freelance developer to type 465 whenever an app asked where to send mail securely. She did the same while setting up alert emails for a pottery-class booking site that runs its own Claude Managed Agents server, and the server log objected:

```
mail.port: 465 is a port for TLS from the first byte
```

A self-hosted Managed Agents server treats `465` as a settings error for `mail.port`, the setting that holds the mail server's port number. The value to use is `587`. The same message also appears in the output of the `check-mail` command, which reports mail errors. She changes `mail.port` to `587` and then restarts the server, as every settings fix requires.